**Passing run-specific context to a Claude Code scheduled task**

An alerting tool or deploy pipeline often needs to tell a Claude Code cloud scheduled task what happened this time: which alert fired, or which log shows the failure. That context can travel with the POST request that starts the run, and it is delivered next to the task's saved prompt. Nothing parses it, so a caller that sends JSON should expect the task to see one literal string, with no fields extracted. The place for it is the optional `text` field in the body sent to the task's `/fire` endpoint, which is in research preview.